After a client kickoff call, an account director needs two different things: the short written overview for her notes, and the recorded conversation for a colleague who wants a transcript. She asks which kinds of results to look for.

The `zoom-mcp` skill in the partner-built Zoom plugin for Claude, part of Anthropic's knowledge-work-plugins repository, covers search and retrieval through Zoom's hosted MCP server, which gives AI agents tool access to meetings and recordings. It says two result families matter most:

- **Recap-oriented results**: the AI summary, meeting-linked documents, recordings and related assets.
- **Recording-oriented results**: cloud recording references and transcript-capable resources.

Her written overview falls in the recap-oriented family, since that is where the AI summary sits. Her colleague's request points to the recording-oriented family, which holds the transcript-capable resources. The skill names `examples/transcript-retrieval.md` as the main retrieval workflow.